"Building with the Claude API", the Claude Academy course for software engineers working with the Claude API, includes tool use among its learning goals. Learners find out how to integrate Claude's tool use capabilities, also called tool calling in the course, so that an application's functionality is extended. Two kinds of extension are named: custom tools and web search.